**Which header a tunnel-creation request cannot omit**

When assembling a Claude API request that creates an MCP (Model Context Protocol) tunnel, one beta value has to be present: `mcp-tunnels-2026-06-22`, placed in `anthropic-beta`. The request can also carry `anthropic-version`, for example `2026-10-21`, and it can include or leave out `anthropic-workspace-id`. Those three are the headers defined for Create Tunnel, `POST /v1/tunnels`, an endpoint of the Tunnels API. As a research preview, that API can change with no deprecation period.